**Target, certificate and promotion policy in agent-driven modernization**

Critical systems such as those in banking are kept trustworthy by change management, review and approval. Anthropic's forward deployed engineers observe, in their September 2026 guide to AI-driven code modernization, that these processes assumed a human author for each change and a human reviewer for each diff. Projects that were once planned as multi-year, all-hands efforts can now be completed in months or weeks, they write, yet the organizational work before and after is often unchanged. With agents writing changes faster, mobilizing the organization around those changes becomes the bottleneck.

The guide has a team define three things before it builds the workflow that writes the changes. The *target* states the tech stack and behavior that the modernized code must have. The *certificate* lists the conditions that changes must meet to be considered correct in the target state. The *promotion policy* describes the path by which certified changes get into production at the rate they are produced.

The changes themselves come from the *agentic workflow*, a custom Claude Code dynamic workflow that splits the modernization among many smaller subagent workstreams running in parallel. It is built around the target, the certificate and the promotion policy.

This design shapes how the certificate is written. The guide advises picking the conditions that give the strongest cumulative evidence that a change is correct against the target. Each condition should also be checkable without a human in the loop. That property lets the workflow iterate on a change until the change meets the certificate, or flag it for human review when it cannot.